Suppose you wrote a skill for Claude Code, made a request it should handle, and Claude ignored it. Begin with the `description` field in the skill's `SKILL.md`: it should hold the words people would actually use when asking for this task. Next, make sure the skill is listed when you ask Claude this question:

```text
What skills are available?
```

Then rephrase the request with language nearer to the description and see whether the skill triggers this time.